A DevOps engineer asks whether a request that looks up the email at run time, instead of spelling it out, would get past Claude Code's check.

```
curl -A "$GIT_AUTHOR_EMAIL"
```

It would not. Claude Code's privacy mod refuses calls that hold the user's address and a word that declares who is calling, here `curl -A`. Its `COMPUTED_ADDRESS` list stands in for the address when such a word is on the same line. The list covers `git config user.email` in its usual spellings, unless it is given a value to set, plus `$GIT_AUTHOR_EMAIL` and `$GIT_COMMITTER_EMAIL`. It also covers the names `CLAUDE_CODE_USER_EMAIL` and `CCR_SESSION_ACCOUNT_EMAIL`, the two variables that can hold the address in a cloud session, however the line reads them. The account's address written out is treated more broadly: it counts with a word anywhere in the text.